A proxy between the `ant` CLI and the Claude API might require its own header, which the latest version of `ant` reads from the `ANTHROPIC_CUSTOM_HEADERS` environment variable. Custom headers are not available on Claude Models on Google Cloud (Anthropic managed), where the variable is ignored. Confirming that such a header goes out, or seeing which beta header a `beta:` command attaches, means viewing the actual request. Rerun the command with `--debug`.

```bash
ANTHROPIC_CUSTOM_HEADERS="X-Team: docs" ant --debug beta:agents list
```